**I'm adapting the memory_distill work_request.md prompt from the claude-cookbooks repo. I count four values to fill in: the memory folder, the transcript paths and two agent names. Have I got them all?**

Yes, that is the full set. This template from Anthropic's Claude Managed Agents examples has four placeholders. `{mem_dir}` is the memory directory that receives the distilled material. `{input_paths}` holds the transcript files and sits inside `<inputs>` tags:

```
<inputs>
{input_paths}
</inputs>
```

The other two, `{analyzer_name}` and `{organizer_name}`, are the names of two predefined agents. Both appear in quotation marks where the prompt introduces those agents. The file's full path in the repository is `managed_agents/example_data/memory_distill/prompts/work_request.md`.